A meal-kit company is switching CI vendors and writing the script that removes the old vendor's Claude access. The developer has two worries: which object goes first, and whether a retry after a timeout will break.

The objects are Workload Identity Federation (WIF) resources, and the Claude Admin API removes them by archiving, a soft delete. Retrying is safe, because archiving an already-archived service account, issuer or rule succeeds. Order does matter: an issuer (the registered identity provider) or a service account returns `400` on archive while a live federation rule references it. The rule goes first. In Python, with an `org:admin` OAuth token:

```python
client = anthropic.Anthropic()

client.organization.federation.rules.archive("fdrl_01ABCDEFabcdef0123456789XY")
client.organization.federation.issuers.archive("fdis_01ABCDEFabcdef0123456789XY")
client.organization.service_accounts.archive("svac_01ABCDEFabcdef0123456789XY")
```

Every live rule pointing at the issuer or service account must be archived before those last two calls.